**Memo to tool authors: what the async loop needs from each tool**

Our Python service calls the Claude Messages API in its own loop, because the SDK's tool runner doesn't support async tools, the feature that lets slow work run in the background on supported models. The loop replies to slow calls with running results, holds `wait` calls, sends each outcome afterwards as a late result, ends any call that it stops, and continues when Claude finishes a turn with a call still open. Tools plug into it under these rules.

**Turn failures into results.** When a quick tool fails or a slow one can't start, answer the call and let the loop go on:

```python
try:
    content = read_manifest(package)
except Exception as error:
    first_results.append(
        {
            "type": "tool_result",
            "tool_use_id": call.id,
            "content": f"{package}: could not read the manifest: {error}",
            "status": "failed",
        }
    )
```

`read_manifest` stands for your function, and `first_results` is the list of answers to the current response. An error that escapes costs more than one call. Claude's response is lost, and so are late results that were ready to send. Their calls remain `running`, and the `unexpected tool_use_id` error can appear when the conversation is sent again.

**Name the work in the text.** The example's error starts with the package, just as the output of `run_tests` does in Anthropic's tutorial. Repeat that identifier in successes and in errors.

**Distrust what you pass along.** A test log or similar real output may include text that we don't control. Treat it as untrusted.

**Flag risky steps.** A tool that deploys, pays or does something comparable must follow Anthropic's guidance on handling async tool output safely.